**Q: Suppose Claude has merged, deleted and bulleted everything it can, and the Clinical Trial Forecast report part is still too long. What then?**

A: The sixth and last cutting step of the `condense_part.md` prompt applies. That prompt belongs to Anthropic's Clinical Trial Forecast skill in the anthropics/life-sciences repository. If the part is still over its word ceiling, Claude is told to shorten the remaining subsections in proportion to their load. Load comes from a ranking, given in the prompt, of where the forecast's uncertainty sits. One item is exempt from this final squeeze: the headline table is never shortened.